`isNumeric` is a helper inside `createTable` in the S&P Global tear-sheet skill. It strips commas, dollar signs, percent signs and parentheses from a cell's string, then checks that the remainder is non-empty and a number. `createTable` right-aligns a body cell only when the cell is outside the first column and `isNumeric` passes; every other cell is left-aligned.

```javascript
function isNumeric(val) {
  if (typeof val !== "string") return false;
  const cleaned = val.replace(/[,$%()]/g, "").trim();
  return cleaned !== "" && !isNaN(cleaned);
}
```